# Onboarding Memo: What a Spending Cap Does to Our Workflow Sessions

**To:** engineers joining the team
**Subject:** budgets on Claude Managed Agents sessions that use dynamic workflows

Each of our research sessions is created with a budget, a cap on consumed list cost. The amount is in cents, so "500" is $5. You will see a session hit its cap in your first week, and it helps to know what is normal.

Enforcement happens on the platform. Before any model request goes out, consumed list cost is checked against the cap, and the thread is paused if the cap has been reached. The session ends up idle with `stop_reason: budget_reached`. Nothing is terminated, and the session does not go on overspending.

On the event stream you will first see `session.thread_status_idle` from each thread as it pauses. Next comes `session.usage`, which holds the session's cumulative usage and tracked list cost. Last is `session.status_idle` with `budget_reached`.

Open workflow runs report separately. A run that the budget pauses gets `workflow_run.status_idle`; three paused runs produce three such events. When a run starts moving again, it gets `workflow_run.status_running`, which is your confirmation that the run resumed.

Do not look for a "resume" event, because no event you send restarts a session paused at its cap. You have two options, and each one is an update to the session's budget:

- Change the budget to a value above the consumed list cost. Pick this when the session should still have a limit.
- Remove the budget with `"budget": null`. Pick this when the session should finish without a cap.

An accepted update resumes the paused work automatically.